Noor is tracing a delicate race condition in one terminal while her other sessions keep sending updates. She wants to know that something came in without Claude reading it mid-investigation.

The Claude Code setting `crossSessionInbound` chooses what a session does with incoming cross-session messages. It covers messages that her other sessions send with the `SendMessage` tool or through the desktop app, and messages posted to the session's inbox socket. It takes three values:

- `accept` delivers each message to Claude.
- `hold` shows a notice for each message and doesn't deliver it. If an `accept` later applies under the setting's precedence rules, Claude Code releases the held messages.
- `refuse` drops each message without delivering it.

Noor sets `hold` in a settings file and changes it to `accept` when the investigation is over. Claude Code holds at most 100 messages and drops the oldest past that.